Taped to Hana's monitor is a sticky note listing the Claude commands she keeps forgetting. She is a computer science student working in VS Code, and she would rather look them up where she types.

The Claude Code VS Code extension has a command menu for this. Typing `/` in the prompt box opens it, and its entries either run a command or change how Claude Code is set up. The **Slash commands** entry lets Hana browse the commands, filter them and run one, such as `/usage` or `/remote-control`. That entry requires extension version 2.1.257 or later.

Some entries in the menu carry a terminal icon. Selecting one of those opens it in VS Code's integrated terminal, so a terminal appearing at that point is expected.